**Is a restart needed after editing Claude Code settings files?**

Quitting and relaunching Claude Code was not necessary after a settings file edit once the August 25, 2025 release was installed. That release applied changes to settings files immediately, so the new configuration was picked up with Claude Code still running. The version that brought this no-restart behavior was Claude Code 1.0.90.